**We back our self-hosted Claude Managed Agents vaults with AWS Secrets Manager. After I delete a credential, can its secret still be brought back?**

It can, for a while. AWS Secrets Manager keeps deleted secrets, and you can recover one until its recovery period ends. Azure Key Vault works the same way in this respect.

So on a self-hosted Claude Managed Agents server, archiving or deleting a vault credential doesn't necessarily erase the secret right away, even when the deletion in the secret manager went through. This is a change from hosted Claude Managed Agents, where archiving a vault or credential purges its secrets. With either of these two secret managers, treat the secret as recoverable until the recovery period is over.